The typography specification of the S&P Global funding-digest skill sets a size for each kind of text on its one-slide funding briefing. The title is 28–32pt, bold and white on the near-black header bar. Stat numbers are 36–44pt bold, and their labels are 10–12pt medium gray. Takeaway text is 12–14pt and left-aligned. Table text runs 9–11pt, link text is 9–10pt in muted blue, and the footer is 8pt medium gray.